One token separates the 5.5 and 5.6 versions of Claude Opus and Claude Sonnet in tool overhead on the Claude API. Claude Opus 5.5 and Claude Sonnet 5.5 each add 286 tokens, while Claude Opus 5.6 and Claude Sonnet 5.6 each add 285. Both figures assume that at least one tool is provided and that `tool_choice` is `auto` or `none`. They measure the tool use system prompt, the prompt that the API includes by itself to enable tool use.